**Porting `response.stop_reason` to a streaming call**

*With `client.messages.create` in the Anthropic Python SDK I printed `response.stop_reason`. What's the equivalent when I loop over stream events?*

Wait for the `message_delta` event and read the field from its `delta`:

```python
client = anthropic.Anthropic()

with client.messages.stream(
    model="claude-opus-5-6",
    max_tokens=1024,
    messages=[{"role": "user", "content": "Hello!"}],
) as stream:
    for event in stream:
        if event.type == "message_delta":
            stop_reason = event.delta.stop_reason
            if stop_reason:
                print(f"Stream ended with: {stop_reason}")
```

The type check selects the only event of the Claude Messages API stream that provides the value. The first event, `message_start`, holds `null`, and the remaining types don't carry it. The inner `if stop_reason:` check prints only when a value is set.